**Where does tracking adoption fit in Claude Academy's Claude Enterprise deployment course? I assumed "Visibility" was just about logs.**

Visibility covers more than the record of what happened. In Claude Academy's course on deploying Claude Enterprise, Visibility is the fifth of the five rollout decisions, and it answers two questions. One is what happened, which is the record you set up. The other is whether the rollout is meeting its objective, which is where adoption signals come in. Adoption signals are the usage numbers in your analytics, such as active members by group or chats per active member. You compare them with the rollout objective you wrote at the start of the course, which describes what success looks like and any constraints.